Switching off the idle timeout of a self-hosted Claude Managed Agents (beta) SDK worker takes `None` in Python, `0` in TypeScript and `new(time.Duration)` in Go. Extending it to five minutes takes `300`, `300_000` and `anthropic.Ptr(5 * time.Minute)` respectively, so a number copied from Python to TypeScript changes meaning. Periods when the session is idle with a `requires_action` stop reason are not counted. The `EnvironmentWorker` option is `maxIdleMs` in TypeScript, `MaxIdle` in Go and `max_idle` in Python, shown here with `client` as an `AsyncAnthropic` instance:

```python
worker = EnvironmentWorker(
    client,
    environment_id=environment_id,
    environment_key=environment_key,
    max_idle=300,
)
```